# Tuning a chat backend to fail fast

A web service answers users through the Claude API with short, non-streaming calls from the Anthropic Python SDK. The defaults are more patient than a user waiting on a page.

**Start from the defaults.** A non-streaming request is allowed 10 minutes. The SDK also makes up to two retries, for three attempts in total, after connection errors, timeouts, 408, 409, 429 and 5xx responses. A request that times out is among those retried, so shortening the timeout alone still leaves up to three attempts.

**Step 1: shorten the timeout and remove retries for the whole client.**

```python
from anthropic import Anthropic

client = Anthropic(
    timeout=20.0,   # seconds
    max_retries=0,  # default is 2
)
```

A slow call now raises `APITimeoutError` after one attempt, and the service can show the user a message.

**Step 2: tighten one call further.**

```python
client.with_options(timeout=5.0).messages.create(
    max_tokens=1024,
    messages=[{"role": "user", "content": "Suggest a title"}],
    model="claude-opus-5-6",
)
```

**Step 3: give a background call more attempts.**

```python
client.with_options(max_retries=5).messages.create(
    max_tokens=1024,
    messages=[{"role": "user", "content": "Summarize today's tickets"}],
    model="claude-opus-5-6",
)
```

Steps 2 and 3 use `with_options()`, so each override applies to that request.

**Optional: split the timeout.** Besides a float, `timeout` accepts an `httpx2.Timeout` object. After `import httpx2`, `Anthropic(timeout=httpx2.Timeout(60.0, read=5.0, write=10.0, connect=2.0))` sets read, write and connect values individually.